**Self-test: locating the passage behind a Claude search result citation**

A Messages API request to `claude-opus-5-6` contains three `search_result` blocks with citations enabled. "Fares" and "Luggage" are in the first user message, and "Refunds" is in a later tool result. The `content` array of "Refunds" holds four text blocks. The response includes this citation, shown in part:

```json
{
  "type": "search_result_location",
  "search_result_index": 2,
  "start_block_index": 1,
  "end_block_index": 3
}
```

**1. Which search result is cited?**
"Refunds". The index starts at 0 and runs over all `search_result` blocks in the request in the order they appear, through messages and tool results alike, so "Fares" is 0, "Luggage" is 1 and "Refunds" is 2.

**2. Which blocks does it cover?**
The second and third. Position 1 is the first cited block, and the end index of 3 is excluded.

**3. Which fields were left out of the excerpt?**
`source`, `title` and `cited_text`. A full `search_result_location` citation includes these three alongside the three indices.

**4. What would `cited_text` hold?**
The entire text of the second and third blocks of "Refunds", joined together.

**5. The answer used half of one sentence. Could the citation be that narrow?**
Not unless that text is a block of its own. The text block is the minimal citable unit for `claude-opus-5-6`, so finer citations come from sending smaller blocks.

**6. Do two long cited blocks add to the output token count?**
No. `cited_text` is excluded from output tokens.